Samuel, a release manager at a furniture retailer, wants a quick tally of which edition of the support agent each session started from. He hopes to avoid fetching every session one by one.

The list of sessions in the beta Claude Managed Agents API for Amazon Bedrock, `GET /anthropic/v1/sessions`, already carries what he needs. There, each session's agent is a `BetaManagedAgentsBedrockSessionListItemAgent` with just two fields:

```
id: string        (unique identifier of the agent)
version: number   (format: int32)
```

The `version` field is the version of the agent the session was created from. Samuel groups sessions by `id` and `version` straight from the list. For the full `agent` definition, he would have to retrieve an individual session by its `id`.